After a wrist injury, a web developer wants to speak his prompts to Claude Code on his Mac. He gets `Microphone access is denied`, opens System Settings → Privacy & Security → Microphone, and scrolls the list twice. His terminal app isn't on it.

Searching further won't help, because a terminal that is missing from that list has no toggle to enable. Claude Code voice dictation, turned on with `/voice`, needs microphone permission granted to the terminal app. The fix is to reset the terminal's microphone permission state, so that the next `/voice` run triggers a fresh macOS permission prompt. He runs `tccutil reset Microphone <bundle-id>` with his terminal's identifier, quits the terminal with Cmd+Q, and reopens it. He then starts Claude Code, runs `/voice`, and allows access. Including the bundle ID matters, since omitting it revokes microphone access from every app on the Mac.